The maintainer of a PHP issue-tracker plugin wrapped a Claude call in his own timing record, closing it on the line after the call. Whenever the call threw an exception, that closing line was skipped.

The OpenTelemetry pattern for wrapping an Anthropic PHP SDK call handles this case. A span is the record of one traced operation. The code gets a tracer from `OpenTelemetry\API\Globals`, starts the span, and activates it, which returns a scope. The SDK call goes in `try`, and both cleanup steps go in `finally`, where they run even after an exception:

```php
use OpenTelemetry\API\Globals;

$tracer = Globals::tracerProvider()->getTracer('my-service');
$span = $tracer->spanBuilder('summarize_issues')->startSpan();
$scope = $span->activate();

try {
    // Anthropic SDK call goes here.
} finally {
    $scope->detach();
    $span->end();
}
```

With the call inside, the `summarize_issues` span contains the SDK span, which contains the Claude API span.